**Tab-management results versus other member results**

`new_tab`, `list_tabs`, `switch_tab`, and `close_tab` are the tab-management members of Claude's browser use tool (`browser_toolset_20260801`), and they follow the tightest result rule in the toolset: each one's `tool_result` consists of exactly one `browser_state` block. A `tool_result` is the block your application sends back to answer a call from Claude. For the toolset as a whole, the permitted content types are limited to `text`, `image`, and `browser_state`. No member result may contain any other kind of block.